The script in the `clean_gone` command (commit-commands plugin, anthropics/claude-plugins-official) looks up a worktree for each [gone] branch, that is, each local branch already deleted on the remote, and removes it under two conditions:

```bash
worktree=$(git worktree list | grep "\\[$branch\\]" | awk '{print $1}')
if [ ! -z "$worktree" ] && [ "$worktree" != "$(git rev-parse --show-toplevel)" ]; then
  echo "  Removing worktree: $worktree"
  git worktree remove --force "$worktree"
fi
```

Removal happens only when a worktree path was found and that path differs from the current repository's top level.